# Design note: what gets deleted and what stays in Claude Desktop v18.19841.1

Two managed settings in Claude Desktop v18.19841.1 (2026-12-01) deal with saved items on users' computers. One deletes them automatically, and the other leaves deletion to the person.

**Automatic deletion of remote Code sessions.** The release added the boolean `codeSessionRetentionIncludeSshAndWsl`, which deletes idle SSH and WSL Code sessions. Its JSON form is:

```json
{
  "sessionRetention": {
    "codeIncludeSshAndWsl": true
  }
}
```

Any state other than `true` leaves it off. It also depends on `codeSessionRetentionDays` and acts only where that key is set, so the two are meant for the same configuration. Deletion is permanent and can come quickly: sessions that are already more than 7 days beyond the retention period can be removed soon after a device gets the key. Files on the SSH host and inside WSL are kept.

**Manual deletion of scheduled tasks.** With `scheduledTasksEnabled` set to `false`, the release kept Scheduled in Cowork and Routines in Code available for as long as a person had tasks saved on the computer. The tasks do not run. Each page shows them with a Delete button and no other control.

**Order of deployment.** The retention key should go into a device profile only after all devices are updated. Older versions on Linux can reject a profile because of one key that they do not know, and older versions on Windows reject a profile that contains only unknown keys. A rejection has a wider cost, because the settings made in Setup then stop applying as well.